**Q: My scheduled Cowork task needs a connector tool I set to "Always ask." I'm never around when it runs. How do I exempt only that task?**

With "Always ask" on, Claude is built to request approval before each use of the tool, so a scheduled task in Claude Cowork may sit waiting for your reply or finish without using the tool. You can grant an exception to one task:

1. On the web or in Claude Desktop, click "Scheduled" in the left sidebar.
2. Open the task and edit it.
3. Set its approval mode to Manual.
4. When Claude asks about the tool, choose "Allow for all scheduled runs."

That task can then use the tool without asking. "Always ask" is rolling out gradually on Pro, Max, Ultra, Team, and Enterprise plans.